`memory_store_id` is the one required argument of the `anthropic_beta_bedrock_memory` data source in the Anthropic Terraform provider. It is a String containing the ID of the memory store that holds the memory, written in the form `memstore_...`. A memory here is a text document at a path inside that store. The schema lists four further arguments, all optional: `betas`, `find_one_by`, `memory_id` and `view`.

```hcl
data "anthropic_beta_bedrock_memory" "example" {
  memory_store_id = "memstore_..."
  memory_id       = "mem_..."
}
```